Luis manages marketing for a chain of bakeries and has commissioned an agent, built on Claude, that makes short videos and posts them to social media. With so many stages between idea and published post, he wonders how anyone will know where things went wrong.

Complex workflows like this one are where environment inspection, letting Claude observe the results of its actions, becomes especially valuable. An agent that creates and posts videos might need to:

- generate video content using various tools
- verify the output's quality and timing
- check that audio and visual elements align correctly
- confirm successful posting to social platforms

Only the first item produces anything; the other three inspect what was produced or sent. Luis can ask his developer to build those three checks into the agent so that Claude examines the video and confirms the post went through.